Responding to a Safety Case is a closing action in Anthropic's Safety Cases API, a beta part of the Compliance API. A Safety Case is a case that Anthropic sends an organization, listing flagged messages for its team to investigate. As soon as the response goes through, the case is closed and the finding stays as submitted, with no later change possible. The practical order of work follows from that: read the flagged messages listed in `transcripts`, complete the investigation, and only then send the response.